A vocabulary list, a misconceptions table and an exit-ticket sort get no built-in rendering from their key names in the `k12-lesson-plan-creation` skill of anthropics/k12-teacher-skills; Claude builds each of them out of blocks in `lesson.json`. One exception exists among the keys of the `shared` content registry. The callout that shows a lesson's target standard is put together from `standard_code` and `standard_text`, and the key that does this is `standard`.